A tool for saving lesson plans is written and the storage is ready, but Nadia's education connector hasn't yet told Claude that it can take files. She wants to know where that announcement goes.

An MCP server advertises file transfers (the experimental extension `io.modelcontextprotocol/files`, on MCP revision 2026-07-28) in its response to `server/discover`, under `capabilities.extensions`. Because Nadia's server takes uploads, the value is `{ "upload": {} }`. This example omits the response's other members:

```json
{
  "supportedVersions": ["2026-07-28"],
  "capabilities": {
    "extensions": {
      "io.modelcontextprotocol/files": { "upload": {} }
    }
  }
}
```

A server that only returns files sets the value to `{}` instead. Even if Nadia later adds exports, she leaves `download` out of this response, because `download` is a client setting.